**My custom Agent Skill is installed, yet Claude skips it on requests where it should obviously apply. What should I look at first?**

Start with the `description` in the Skill's YAML frontmatter. Claude matches your request against that field when determining whether to trigger the Skill, and before triggering, only the name and description are in context. The description must say two things: what the Skill does and when to use it. This one covers both, with the capabilities first and the trigger conditions second:

```yaml
description: Extract text and tables from PDF files, fill forms, merge documents. Use when working with PDF files or when the user mentions PDFs, forms, or document extraction.
```

If yours states only what the Skill does, add the "when."